**I was going to feed an LLM a well-regarded "data engineering best practices" article and have it produce our pipeline skill. Surely polished industry advice beats our messy internal notes?**

Your internal material is the stronger input. Synthesizing an Agent Skill by handing a body of existing knowledge to an LLM is a sound approach, but what you hand over should be specific to your project and not a generic reference. A data-pipeline skill built from your team's actual incident reports and runbooks will outperform one built from that article. The reason is what those documents contain: your schemas, the ways your pipelines fail, and the procedures your team follows to recover. A general article written for everyone doesn't capture those.